**I saw a 300k output figure for Claude Opus 5. Does that apply to my ordinary real-time calls?**

It doesn't. On the synchronous Messages API, Claude Opus 5 tops out at 128K output tokens. The 300k figure is a beta capability of the Message Batches API, and it requires this beta header:

```text
output-300k-2026-03-24
```

With that header, batch requests to Claude Opus 5 can produce up to 300k output tokens. Eight other models get the same batch ceiling from the same header: Claude Opus 5.5, Claude Opus 4.8, Claude Opus 4.7, Claude Opus 4.6, Claude Sonnet 5.5, Claude Sonnet 5, Claude Sonnet 4.6, and Claude Haiku 5.5. If a single response must exceed 128K tokens, send it as a batch request.